**Q: Out of habit I typed `0oa1b2c3*` into the subject field of my Anthropic federation rule. I only want my one Okta service app to get in. Is that fine?**

Replace it. When a Workload Identity Federation (WIF) rule for the Claude API is meant to identify a single Okta service app, `subject_prefix` should hold that app's entire Client ID, and it should not end in `*`. The field is matched against the token's `sub` claim, which Okta sets to the Client ID for a service app using the `client_credentials` grant. Copy the ID in full from the app integration you created in the Okta Admin Console:

```json
"match": {
  "subject_prefix": "0oa1b2c3d4e5f6g7h8i9",
  "audience": "https://api.anthropic.com"
}
```